**Q: How do I describe a tool and its arguments in a Claude Messages API request?**

Add an object with a `name` and an `input_schema` to the `tools` array in the body of `POST /v1/messages`. The `input_schema` describes the tool's input: its `properties` list each argument with a `type` and a `description`, and `required` names the arguments that must be present.

```json
"tools": [
  {
    "name": "name",
    "input_schema": {
      "type": "object",
      "properties": {
        "location": {
          "description": "The city and state, e.g. San Francisco, CA",
          "type": "string"
        },
        "unit": {
          "description": "Unit for the output - one of (celsius, fahrenheit)",
          "type": "string"
        }
      },
      "required": ["location"]
    }
  }
]
```

This tool takes two strings, `location` and `unit`. Only `location` is listed under `required`, which leaves `unit` optional.